**Q: I've written plenty of MCP tools. I assume a failing resource callback returns `isError: true` the same way?**

No. In v2 of the MCP TypeScript SDK, `isError: true` belongs to tool results, and resource and prompt callbacks have no such channel. They report a failure by throwing `ProtocolError`, the v2 counterpart of v1's `McpError`.

The audience changes too. The mcp-builder skill's SDK v2 guide, in the anthropics/skills repository, describes protocol errors as JSON-RPC error responses that the client application handles and the model never sees. A tool error, in contrast, is a result that the model reads.